**Scopes for the Compliance API group endpoints**

List Compliance Groups and Get Compliance Group, in the Claude Compliance API, require the `read:compliance_org_data` scope. List Compliance Group Members requires a different one, `read:compliance_user_data`. Walking groups end to end means listing the groups and then listing the members of each, so the Compliance Access Key for that job should be created with both scopes.